**Prompt output in the document-critique template**

The prompt output is the bottom area of the document-critique template in Anthropic's playground plugin. It generates a prompt only from approved suggestions and user comments. The text is grouped under three headings: Approved Improvements, Additional Feedback (non-approved items that have comments) and Rejected, whose items are listed for context only. A copy button accompanies the output and shows "Copied!" as feedback.